**Is there an API call that shows the notices Anthropic has sent our organization about compliance reviews?**

Yes. The Claude API's beta Compliance API has a List Review Notices endpoint, `GET /v1/compliance/review/notices`. It returns Anthropic's notices to the organizations that your API key can reach, with the newest notices first unless you ask for a different order.

One visibility rule decides what you see. Each notice has a `case_ids` field naming the review cases it concerns, and the endpoint returns a notice only when your key can read every one of those cases. If a notice covers three cases and your key can read two of them, that notice is left out of your results.